**One shell only: I need both `ant` and `docker compose` in it for self-hosted Claude Managed Agents. How do I stop them from interfering?**

Strip the Anthropic variables from every Compose call by putting an `env -u` prefix in front of it:

```bash
env -u ANTHROPIC_BASE_URL -u ANTHROPIC_API_KEY -u ANTHROPIC_AUTH_TOKEN docker compose up --build -d
```

The prefix keeps your shell's values from reaching the server. It matters because the `ant` CLI needs `ANTHROPIC_BASE_URL` and `ANTHROPIC_API_KEY` pointed at your self-hosted server. If `docker compose up` runs in a terminal with those settings, Compose passes them on, and the server calls itself instead of the Claude API. When a second terminal is available, keep one for `ant` and the other for `docker compose`.